"Inheriting Placeholder Contrast" is one of the critical anti-patterns listed in the pitch-deck skill of Anthropic's financial-services GitHub repository, a skill that guides Claude in filling investment banking PowerPoint templates. It describes a placeholder with light text on a colored background, such as white on yellow, whose color scheme is kept after real data is filled in, leaving the slide hard to read. The skill explains that placeholder colors are deliberately distinct so they signal "replace me," whereas production slides typically put dark text on light backgrounds for body content.